**A podcast editor that splits long episodes**

A podcast-production tool has an editor agent that struggles with three-hour episodes. Its developer wants it to hand chunks to copies of itself and send show notes to a separate writer agent.

In the Anthropic Terraform provider, this goes in the `multiagent` argument of `anthropic_beta_agent`, under the `multiagent_20261001` type. The `subagents.enabled.predefined_agents` list names the agents that the editor can delegate to. An entry naming an agent has the shape `{ agent = { id = ..., version = ... } }`, and a `{ self = {} }` entry permits delegation to copies of the editor.

```hcl
multiagent = {
  multiagent_20261001 = {
    subagents = { enabled = { predefined_agents = [
      { self = {} },
      { agent = { id = anthropic_beta_agent.writer.id, version = anthropic_beta_agent.writer.version } },
    ] } }
  }
}
```

Entries naming an agent look the same in `workflows.enabled.predefined_agents`, which lists the agents that a workflow can use.